**What fields does a `footerLinksRegexes` entry take in Claude Code, and how does the matched text get into the link?**

The setting, which adds clickable footer badges when a regex matches turn output, is an array of objects. Every object has `type` set to `"regex"`, a `pattern` regex, and a `url` template, and it may add a `label`. Named capture groups carry the text across: a `{name}` placeholder in `url` or `label` is filled from the group of that name in `pattern`.

```json
{
  "footerLinksRegexes": [
    {
      "type": "regex",
      "pattern": "\\b(?<key>PROJ-\\d+)\\b",
      "url": "https://issues.example.com/browse/{key}",
      "label": "{key}"
    }
  ]
}
```

Here `(?<key>...)` feeds `{key}`. The scope is user or managed settings, and no badges render until you set the key, since it's unset by default.